`default_config` and `configs` are the two configuration fields of the `agent_toolset_20260401` toolset in Claude Managed Agents. The first holds toolset-wide settings such as `enabled` and `permission_policy`. The second is a list whose entries set individual tools by `name`. This Python dictionary goes in the `tools` list of `client.beta.agents.create`.

```python
{
    "type": "agent_toolset_20260401",
    "default_config": {"enabled": True, "permission_policy": {"type": "auto"}},
    "configs": [
        {"name": "web_fetch", "enabled": False},
    ],
}
```